**Letting Claude change files through PowerShell unprompted**

For Claude Code to write, append to, clear, or remove files through PowerShell without a permission prompt, a local session can combine the enabled PowerShell tool with `acceptEdits` mode. Then `Set-Content`, `Add-Content`, `Clear-Content`, `Remove-Item`, and the common aliases for them are auto-approved. Limits remain: the target has to lie in the working directory or `additionalDirectories`, a write to a protected path can still prompt, and `Remove-Item` is subject to its own separate check.